**Last successful request: the version each conversation keeps**

The `system` and `tools` of a conversation's last successful request are what it should keep receiving after a release changes them, on Claude API models with preserved thinking such as Claude Opus 5.6. Its newest thinking was produced after that version, so an earlier version would invalidate it. Even a fix that makes code append-only can count as such a change. Updated values go to new conversations. Safety is the exception: a tool removed or instruction changed for safety reaches running conversations through an appended system message, carrying a `tool_removal` block (with its beta header) for a tool.